**The GitHub login button at claude.ai/code**

The GitHub login button can be the only thing that claude.ai/code shows. To work in a GitHub repository in a Claude Code cloud session, connect your GitHub account, or run `/web-setup` from your terminal, inside the Claude Code CLI, if you use the GitHub CLI. If you'd rather not connect GitHub at all, Remote Control lets you run Claude Code on your own machine and monitor it from your browser or phone.